Switching on the web tools is only half the setup for a Claude Managed Agents (beta) job that needs current information from the web. Take a report on competitors' prices, run in an environment with `limited` networking. Its agent has `web_search` and `web_fetch` at `enabled: true`, yet searches and fetches come back with nothing, because the environment names no hosts that they may contact. The other half is to put every site the report reads into the environment's `allowed_hosts`. That list is not exclusive to the two web tools: a host placed on it is open to the session's sandbox as well.